Claude Code, when an organization deploys it, can run through Anthropic directly or through a cloud provider. The direct routes are Claude for Teams, Claude for Enterprise and the Anthropic Console. Cloud routes include Amazon Bedrock, Claude Platform on AWS, Google Cloud's Agent Platform (formerly Vertex AI) and Microsoft Foundry. Choosing among these options settles where model inference runs. It is a different question from hosting Claude Code cloud sessions on compute that the organization operates, which is the job of self-hosted environments.